Recorded request bodies guard a translation service against regressions: tests in Go and Java compare each outgoing call to Claude, character by character, with a saved copy. The developer fears that the SDK upgrade will invalidate every saved file, since the message types were reorganized.

Splitting `MessageParam` into `UserMessageParam`, `AssistantMessageParam`, and `SystemMessageParam` is a change to the SDK's types. The Claude Go SDK v2 and Java SDK v3, both for API version `2026-10-21`, send the same message JSON as their previous major versions, with one exception: the order of the keys in a beta system message. In Java v3, such a message has `role` before `content`.

Saved user, assistant, and non-beta system messages therefore still match. For beta system messages, either re-record the saved copy or compare parsed JSON, so that key order doesn't fail the test.